`/quality-report` is a command included in Quality Supervisor, a plugin for Qase listed in the Claude marketplace. It runs a full Quality Supervisor sweep on a Qase project and produces a consolidated quality report. The command appears in the listing alongside the plugin's eight individual analysis components, such as `analyzing-test-flakiness` and `assessing-release-readiness`.

```
/quality-report
```